**Why SSH sessions in Claude Desktop end after an administrator's change**

A user's remote Code session and terminal close, unsent messages vanish, and Claude Desktop refuses both a new session and a new connection to the machine. This happens within minutes of the device applying an updated `sshHostAllowlist`, the list of permitted SSH hosts, that no longer covers the machine. An empty list, `[]`, has this effect on all hosts. The loss is permanent even if the administrator allows the host again. Versions earlier than 19.28495.1 don't stop an already running session, and later versions hold back when they can't be certain what the list is.